**Batch results with no errors and missing answers**

A Claude API batch finishes, its results list no errors, and still some requests have no answer. Scanning for failures won't locate them, because a declined batch request isn't reported as a failure. The developer finds them by checking which results have `stop_reason` equal to `refusal`, gathers the matching requests, and resends them. The results to run that check on are the ones that look healthy, since a refused batch request carries the result type `succeeded`.